**Acting on a single memory in the Claude API beta**

Two identifiers locate an individual memory in the Claude API beta: the `memory_store_id` of the store that contains it, and its own `memory_id`.

```
/anthropic/v1/memory_stores/{memory_store_id}/memories/{memory_id}
```

To change that memory, send POST to this path, which the beta reference calls Update a Memory. To read it, send GET (Retrieve a Memory). To remove it, send DELETE (Delete a Memory).